Marisol maintains a Linux app for a telescope club. Sessions have passwords, members ask to steer one another's cameras, and the clubhouse network goes through a proxy. She wants to find the class behind each of these situations. The Zoom Video SDK for Linux gathers them in a category called handlers, which the Zoom plugin's API reference lists with six entries.

Passwords go to `IZoomVideoSDKPasswordHandler`. Cameras involve two classes: `IZoomVideoSDKCameraControlRequestHandler` deals with camera control requests, and `IZoomVideoSDKRemoteCameraControlHelper` deals with remote camera control. Proxy settings belong to `IZoomVideoSDKProxySettingHandler`. The remaining two are `IZoomVideoSDKRecordingConsentHandler` for recording consent and `IZoomVideoSDKSSLCertificateInfo` for SSL certificate info.

Two members of the category do not end in "Handler": the remote camera control class ends in `Helper` and the certificate class in `Info`.